**SDK callbacks in the Zoom Plugin's Unity design guidance**

SDK event callbacks are what the Zoom Video SDK Unity Wrapper emits back to the Session Manager Script, the central script in the Zoom Plugin's Video SDK Unity architecture. The design guidance in this Claude plugin says how to handle them: "Convert SDK callbacks into explicit Unity state updates." In the same architecture, the Session Manager receives the callbacks and updates the Unity scene and UI.